**Q: My Claude Code slash command relies on an optional tool. I assume plugin-dev's marketplace advice is that it should just refuse to run if the tool is missing?**

No. Under Distribution Design, the marketplace guidance in the plugin-dev plugin's command-development skill (`marketplace-considerations.md`, anthropics/claude-plugins-official) says a distributed command should be graceful, meaning it degrades gracefully when features are unavailable. Its feature-detection example checks for a tool like this, then offers reduced functionality without GitHub:

```markdown
if command -v gh > /dev/null; then
  FEATURES="$FEATURES github"
fi
```

Two neighbouring principles matter too. Self-contained means minimal dependencies and clear requirements, so required and optional tools should be documented. Universal means the command works across platforms and environments. Stopping with an error is what the guidance shows for missing required tools.